**`migrate` explains, `preserved-thinking-migration` executes**

`migrate`, a `/claude-api` subcommand, describes the preserved-thinking check and lists the append-only form of each edit. The check is the Claude API's requirement, on models like Opus 5.5+ and Claude Mythos 5.2, that a replayed `thinking` block's conversation match its `signature`. Its counterpart, `preserved-thinking-migration`, is the executable form of that material. It is aimed at a harness that already exists and proceeds by scanning, measuring, fixing and re-measuring.